An eval for a Claude-powered app is judged mainly by whether its owner agrees with it. Its exact shape, whether Python script, CLI or pytest suite, matters much less than two reactions. The owner should look at the inputs and recognize the cases they care about, and should look at the grades and agree that they measure the right thing. The `claude-api` skill's `/claude-api build-eval` command works from this priority.